A landscaping company has just repainted its trucks and replaced its logo, and the owner, Devon, doesn't know which command makes his reports match. He doesn't need one. The brand-style skill in Anthropic's Small Business plugin, which controls how the plugin's pages look and how they are delivered, is meant to be used when an owner asks in ordinary speech. Its listed phrases include "update my brand," "we rebranded," "change my colors" and "make the reports match our new look." Requests about format count too: "change how you give me reports" and "I want Word docs instead." The list isn't closed. The skill covers anything about the look or format of what the plugin hands the owner, so Devon can simply tell Claude, "We rebranded."